Thousands of open CVEs (Common Vulnerability and Exposure entries) can become a manageable queue with a two-step order that Anthropic recommends in its post "Preparing your security program for AI-accelerated offense." A team begins with the CISA Known Exploited Vulnerabilities (KEV) list, then patches whatever scores above a threshold it has chosen. The score is a probability, refreshed daily, that a CVE will be exploited within the next 30 days, and it comes from the Exploit Prediction Scoring System, known as EPSS.